**Should I strip thinking blocks before switching accounts to avoid an error?**

*We have two Claude API accounts and sometimes continue a conversation from one in the other. Some chats used Claude Sonnet 5, some Claude Sonnet 5.5.*

The account mismatch doesn't cause an error. As of September 28, 2026, thinking blocks produced by Claude Sonnet 5.5 worked only in the account that produced them or in an account linked to it. When any other account sent one, the API dropped the block before the model saw it, and the request succeeded. So if your two accounts aren't linked, those conversations continue without that earlier thinking. Blocks from earlier models, Claude Sonnet 5 included, weren't affected by the account restriction.